Dmitri is designing a database table to record each release of a list Anthropic publishes, and he needs to know which columns to create before the first sync.

The response of the Claude API's beta List Eligibility Lists endpoint, `GET /v1/user_profiles/eligibility_lists` (approved platforms only), gives him the schema. Its `data` array holds `BetaEligibilityList` objects, one per version:

```json
{
  "id": "elst_011CZkZEw1jJdr7oATSiWoB2",
  "created_at": "2026-11-20T17:00:00Z",
  "file": {
    "sha256": "9f86d081884c7d659a2feaa0c55ad015a3bf4f1b2b0b822cd15d6c15b0f00a08",
    "size_bytes": 5641440
  },
  "policy": "efs_edc_20261119",
  "type": "eligibility_list"
}
```

The `id` starts with `elst_` and is unique to the version, so it suits a primary key. `created_at` is the time Anthropic published the version, in RFC 3339 format. `policy` is the policy attestation key naming the list, `file` describes the version's file, and `type` is always `"eligibility_list"`.